An indie developer maintains a tabletop-game dice simulator that takes contributions from hobbyists worldwide. He wants an agent to run the test suite and look up library changelogs online, and he reasons that a stray text file in the project could do little harm.

A text file can do harm once an agent obeys it. When a Claude Managed Agents session in a cloud sandbox mounts a repository through the `github_repository` resource, skills under the root `.claude/skills/` directory load at session start as agent instructions, unreviewed. Session tools turn those words into actions: `bash` executes shell commands and `web_fetch` retrieves content from URLs. Instructions planted by an outsider therefore carry real capability.

Because the simulator has external contributors, he should audit the contents of `.claude/skills/` before mounting the repository, and mount it only if he trusts it.